**Limited expert time in evaluating Claude's legal summaries**

Having lawyers read every generated summary costs a great deal of money and time once the volume is large. For that reason, the legal experts who write reference summaries often judge just a handful of outputs, as a validation step ahead of production deployment. This is human evaluation. Quality can also be scored by handing a language model such as Claude a rubric written for the use case, covering factors like coherence, completeness and accuracy. The name for that approach is LLM-based grading.